**Q: Need mic and speaker dropdowns in a Zoom Video SDK for Web app. What lists the devices, and what changes them?**

The Stream object, returned by `getMediaStream()` once you have joined, has matching methods for each device type, as the API reference in the partner-built Zoom plugin shows. To fill the dropdowns, `getMicList()` returns the microphones and `getSpeakerList()` returns the speakers, both as `MediaDevice[]`. To mark the current choice, `getActiveMicrophone()` and `getActiveSpeaker()` each return the active device's ID as a string. When the user picks something else, call `switchMicrophone(micId)` or `switchSpeaker(speakerId)`.

```typescript
const mics = stream.getMicList();         // MediaDevice[]
const speakers = stream.getSpeakerList(); // MediaDevice[]
const micNow = stream.getActiveMicrophone();
stream.switchMicrophone(micId);
stream.switchSpeaker(speakerId);
```